**Designing a table with one row per grading cycle. What columns can I fill?**

Experienced with event streams, new to outcomes in Claude Managed Agents. I assume a cycle's closing event fires only when the grader completes.

**Answer:** It fires in two cases. `span.outcome_evaluation_end` is emitted after the grader finishes evaluating one iteration against the rubric, and also when the session is interrupted while an outcome is active. Each event gives you:

- `id`, `outcome_id` and `outcome_evaluation_start_id`
- `result` and `explanation`
- `iteration` and `processed_at`
- `usage`, with `input_tokens`, `output_tokens`, `cache_creation_input_tokens` and `cache_read_input_tokens`

Allow an empty string in `outcome_evaluation_start_id`, which occurs when an interrupt arrives before any evaluation start event. Outcomes are in beta (header `managed-agents-2026-04-01`).